**Creating a session whose agent works while tools run**

To let an agent in Claude Managed Agents (beta) respond to messages during its tool calls, add one field to the request that creates the session, next to the agent and environment IDs. This Python SDK example does so and then prints the setting:

```python
session = client.beta.sessions.create(
    agent=agent.id,
    environment_id=environment.id,
    async_tools={"type": "enabled"},
)
print(session.async_tools.type)  # enabled
```

The value to pass is `{"type": "enabled"}`. The field's spelling depends on the SDK language: `AsyncTools` in C# and Go, `asyncTools` in Java and PHP, and `async_tools` in Python.